# Letter to a new teammate: what our libraries won't do for Claude sign-in

Welcome to the identity team. You'll maintain our Sign in with Claude integration, which is a Beta Service, so expect endpoints, parameters and behavior to change. Three jobs in it can look as if a library handles them.

**The token request.** Our back end posts the one-time code to `https://auth.claude.com/v1/oauth/token`, which keeps the ID token (a JWT about the user, signed by Anthropic) out of the browser. In Python it's an `httpx.post` whose `json` body has `grant_type` set to `authorization_code`, plus `code`, `code_verifier`, `redirect_uri`, `client_id`, `client_assertion_type` and `client_assertion`. The assertion is a short-lived JWT from our identity provider. We call `raise_for_status()` and read `response.json()["id_token"]`. Be careful about dropping this request into an authentication library in place of its own, because the library might then skip security checks.

**The claims.** Most JWT libraries verify the signature and confirm that `exp` hasn't passed. Many check `iss` and `aud` only when told what to expect, so pass `https://identity.anthropic.com/users` and our client ID. The `nonce` comparison is ours to write: the claim must equal the value that we stored when the sign-in started. Reject the token if any of the four fails.

**Account linking.** Suppose a token brings a `sub` (the user's identifier) that we've never stored, an email address that matches an existing account, and no `email_verified` claim. That user has to log in to the matching account once to prove ownership, and an active login in the browser doesn't excuse them. If they log in to a different account, we don't link it. Never write a `sub` onto an account only because the browser is logged in there, and don't let a library link by email unless it follows every account-linking rule.